Late in a hackathon, Jonas has two plain Python functions: one lists his team's design notes and the other returns a single note. He wants clients of his Model Context Protocol (MCP) server to read both, and he is hunting for two different registration calls.

One decorator does both jobs. In the MCP Python SDK, `@mcp.resource()` creates direct resources (static URI, no parameters) and templated resources (parameters in the URI). It takes the resource URI and a `mime_type` argument, which hints to the client what kind of data is returned.

```python
@mcp.resource("docs://documents", mime_type="application/json")
def list_docs() -> list[str]:
    return list(docs.keys())

@mcp.resource("docs://documents/{doc_id}", mime_type="text/plain")
def fetch_doc(doc_id: str) -> str:
    return docs[doc_id]
```

What makes the second one templated is the `{doc_id}` parameter in its URI.